**Q: Claude API, sending a PDF. Is the block type "pdf", "file", or still "image"?**

It's `"document"`. A content block is one item in a message's list of content, and its `"type"` field tells Claude what kind of item it is. Images use `"image"`, while a PDF uses `"document"`. The fact that the file is specifically a PDF is stated separately, in the `"media_type"` field inside `"source"`. Here is the block in Python, with `file_bytes` holding the base64-encoded PDF as a string:

```python
{
    "type": "document",
    "source": {
        "type": "base64",
        "media_type": "application/pdf",
        "data": file_bytes,
    },
}
```

Note the second `"type"` field inside `"source"`: that one is `"base64"` and describes how the data is supplied.